**We're on a Team plan. I updated Claude Desktop but computer use still isn't working. Is there a minimum version?**

Yes. On Team and Enterprise plans, where computer use (Claude controlling your apps and screen) is in public beta, Claude Desktop must be v18.33141.0 or later. After you download or update from claude.com/download and restart the app, look at your version number. If it's still below v18.33141.0, check for updates again later. On a managed machine where a device policy turns off auto-updates, ask your administrator for v18.33141.0 or later. The version is only one requirement: an Owner also has to turn on computer use in **Organization settings > Capabilities**, and some organizations can't turn it on.